`TracerProvider`, `SimpleSpanProcessor` and `ConsoleSpanExporter` are three classes from `@opentelemetry/sdk-trace` that together form a minimal OpenTelemetry setup for the Anthropic TypeScript SDK. The `TracerProvider` takes a `spanProcessors` array. The `SimpleSpanProcessor` in that array takes an options object whose `exporter` field holds the `ConsoleSpanExporter`. With this provider registered, each span is printed to the console.

```typescript
import { trace } from "@opentelemetry/api";
import {
  ConsoleSpanExporter,
  SimpleSpanProcessor,
  TracerProvider,
} from "@opentelemetry/sdk-trace";

const provider = new TracerProvider({
  spanProcessors: [new SimpleSpanProcessor({ exporter: new ConsoleSpanExporter() })],
});
trace.setGlobalTracerProvider(provider);
```